A legal department manager reviewing budgets asks whether the team's new portfolio rollup means they can cancel their case-tracking software and let the report set each week's priorities.

By its own account, the `/portfolio-status` skill supports neither idea. The skill, part of the litigation-legal plugin in Anthropic's claude-for-legal repository, lists things it does not do. It does not make decisions: "It surfaces what needs attention; the user decides priority." An overdue deadline or a stale matter shows up as a flag, and the lawyer chooses what to handle first.

It also does not replace a real matter management system (MMS). The skill describes itself as "a working-memory rollup, not a system of record." The plugin's README takes the same position, saying that for teams with LawVu, SimpleLegal or Onit the plugin sits alongside those tools as a structured reasoning layer.